Fatima's Model Context Protocol (MCP) client fetches a long list from a server in several batches. She noticed that the server's page marker looked like a number, so she wrote code that parses it and adds one to jump ahead. Against a second server, the marker was a jumble of letters and her parser failed.

The marker is a `Cursor`. In the MCP 2026-07-28 schema it is an opaque token used to represent a cursor for pagination:

```ts
type Cursor = string;
```

Its type is a string, and "opaque" means that the contents are not something for her code to interpret. Digits in one server's token were no promise of a numeric format. Fatima deletes the parsing and the arithmetic, and stores the cursor as an unmodified string.